Every time Oluwaseun fixes something in his accounting firm's internal add-on, he registers a whole new one with "-v2" or "-final" in its name. He would rather keep one entry in the Anthropic organization with a history of releases under it.

Plugin versions fit that need. In the Anthropic Go SDK (anthropic-sdk-go), the beta method `client.Beta.Organization.Plugins.Versions.New` creates a version of an existing organization plugin with POST /v1/organizations/plugins/{plugin_id}/versions and returns `*anthropic.BetaPluginVersion`. To see the history, `Versions.List` sends GET to that same path and returns `*pagination.PageCursor[anthropic.BetaPluginVersion]`, a page of version objects.

```go
// newParams is an anthropic.BetaOrganizationPluginVersionNewParams
v, err := client.Beta.Organization.Plugins.Versions.New(ctx, pluginID, newParams)

// listParams is an anthropic.BetaOrganizationPluginVersionListParams
page, err := client.Beta.Organization.Plugins.Versions.List(ctx, pluginID, listParams)
```

In both calls the string after the context is the plugin ID.